Two test runs of a hiking-trail advisor on Claude Fable 5.2 seem to disagree. The ordinary replay explained each loss of reasoning; the streamed replay printed no explanation, and the developer wonders whether streaming cured the problem.

That conclusion does not follow. The replay script `drop_block_probe.py` builds its "why:" line from `anthropic-thinking-prefix-mismatch`, a response header that hints at which history edit invalidated a `thinking` block. The header can be missed on streamed responses, so `--stream` mode may print no "why:" line. A partner cloud's proxy is not guaranteed to forward it either. Anthropic has not published it, and it may change or stop without notice.

A missing header means no diagnosis, not no break. Detect breaks by running `prefix_diff.py` over consecutive requests, and confirm them in `input_transformations`, which the beta header `thinking-binding-controls-2026-08-01` adds and which streams deliver in `message_start`.